A junior developer named Hyun-woo has asked Claude, in a GitHub comment, to make a code change. He wonders whether it can only talk about the change or can carry it out, and how he would follow its progress.

His team uses Claude Code Action from anthropics/claude-code-action in tag mode, also called Interactive Mode, which is the mode that responds to `@claude` mentions, issue assignments and labels when no `prompt` is set. Tag mode has full implementation capabilities, so his request is within its scope. It also creates a tracking comment with progress checkboxes, which is where he can watch the work advance.

The mode is intended for interactive code assistance, Q&A and implementation requests. Its description appears in docs/experimental.md, which warns that experimental features are unstable, lack support for production use, and may be changed or removed at any time.